**Troubleshooting agent where each step decides the next**

*Our telecom support agent checks the line status, reasons about it, then picks the next check. Would moving the calls into code speed that up or cut cost?*

Probably neither. Programmatic tool calling lets Claude call tools from a script in the code execution container, and it is a weak fit for strictly sequential work. When each call depends on Claude reasoning over the previous result, the script cannot skip the model round trip. Anthropic's internal evaluation on a production Claude model tested this pattern on τ²-bench, which covers airline, retail and telecom domains with one or two sequential tool calls per turn. Scores stayed the same, and cost rose by roughly 8 percent.